**Q: I assumed SMS login codes for Claude were a paid or business-only feature. Which plans actually get them?**

They aren't limited to paid plans. Two-step verification by text message, where Claude texts you a six-digit code after you sign in, is available on the Free, Pro, Max, Ultra, and Team plans. Two groups are excluded: users in an organization on the Enterprise plan, and users whose organization requires single sign-on (SSO) for their email domain. If you're in either group, you can't set it up, and a message tells you so at the point where you click "Text me a code."